A Zoom Meeting SDK Web Component View client should be created once, not on every render. In React, the Zoom plugin in anthropics/knowledge-work-plugins achieves this with an effect whose dependency array is empty: it calls `createClient()` and stores the result in `clientRef`, a `useRef` typed with `ReturnType<typeof ZoomMtgEmbedded.createClient>`. The div that holds the meeting, 100% wide and 500px high in the example, is attached to another ref, `containerRef`. The package path for `ZoomMtgEmbedded` is '@zoom/meetingsdk/embedded'.

```tsx
useEffect(() => {
  if (!clientRef.current) {
    clientRef.current = ZoomMtgEmbedded.createClient();
  }
}, []);

<div ref={containerRef} style={{ width: '100%', height: '500px' }} />
```